The `resource` field of a Claude for Office `access_policies` statement is what adds granularity to an allow or deny rule, and its `type` is the extension point. Today the resource is a document, either `open_file` or `uploaded_file`. A document is identified by its Microsoft Purview sensitivity label, and the open document can also be identified by its file path. Further resource types plug into the same shape without needing a new config key.